**Q: Writing a key-rotation runbook. Our script swaps the old signing key for the new one in a single step. Safe for Claude Workload Identity Federation?**

No, split it up. Anthropic caches your JWKS (published public keys) in `discovery` and `explicit_url` modes, so rotate in this order:

1. Add the new key to the JWKS at least 15 minutes before your identity provider signs with it.
2. Start signing with the new key.
3. Remove the old key only after the tokens it signed have expired.

Managed providers typically do this on their own. If you operate the issuer, such as a self-managed Kubernetes cluster, a SPIRE OIDC discovery provider, or an Okta custom authorization server with a configured rotation schedule, confirm that your policy publishes keys ahead of first use.